Halfway through a twelve-page competitor analysis, a market-research dashboard loses its connection to `claude-opus-5-6`. The current fix restarts from zero, so analysts watch the same six pages appear twice.

Streaming requests to the Claude Messages API can be picked up after an interruption instead. For Claude 4.6 and later models, the capture-and-resume strategy has three steps:

1. **Capture:** keep everything that arrived successfully before the error.
2. **Continue:** send a new API request with a user message holding that partial response and an instruction to carry on.
3. **Resume:** stream the remainder from the point of interruption.

The dashboard can then append the new text under the six pages already on screen. One kind of stream is excluded: if the request uses structured outputs or strict tools, throw the partial output away and send the request again.